**What to log so EFS records can be traced to a customer**

*We serve many Enterprise Frontier Safeguards customers through the Claude API. If something comes up later, what should I have saved to work out whose request it was?*

Save two identifiers side by side. Whenever a response has a message ID of the form `msg_...`, write it to your log along with the user profile ID of the customer the request was for, which is the value you sent in the `anthropic-user-profile-id` header. For a platform serving Enterprise Frontier Safeguards (EFS) customers, that pairing can help you trace Safety Cases and Access Transparency records back to a particular customer. Do it for each response that has such an ID.